**When Claude Code's default model is unavailable**

An unavailable default model used to stop Claude Code with an error. From version 2.1.332 it steps down to an older model, within two limits. Auto mode restricts the choice to models it accepts, and on Microsoft Foundry the step-down halts above Claude Sonnet 4, Opus 4 and Opus 4.1, which now count as retired there; pinning any of the three produces a retirement warning. This fallback applies to a Default pick and to the flag `--model default`.